**Q: I was browsing the anthropics/claude-cookbooks repo on GitHub and found `.claude/commands/model-check.md`. What is that file for?**

It defines a Claude command named `model-check`. The description in its front matter reads:

```yaml
description: Validate Claude model usage against current public models
```

The command works on a pull request. Claude is told to review the changed files it has been given for Claude model usage, compare the model references in them with the current list of public models, and report the problems it finds. Those problems include older models, internal or non-public names, and dated model IDs. The Claude Cookbooks repository holds code and guides for developers building with Claude, and this command checks the model names used in proposed changes to it.